**Share** in a Claude Science chat gives teammates a view-only copy of the conversation so far. Messages added afterward are included once you click **Share** in the chat and then click **Update**. Teammates who go on to continue the shared chat keep a copy of its messages and files.